**Q: A coworker told me to set up a "routine" in Claude Code, but everything I see says "scheduled tasks." Are these two different features?**

They are the same feature. Claude Code cloud scheduled tasks, which are saved configurations that run automatically in the cloud and are in research preview, were previously called routines. The old name survives in several places:

* The web address is still `claude.ai/code/routines`.
* In the CLI, `/routines` works as an alias for `/schedule`.
* Some versions of the Desktop app, when used with a third-party provider, still show a **Routines** sidebar entry, a **New routine** button, and other labels with the earlier name.

Parts of the API keep the word too. Your coworker is asking you to create a cloud scheduled task.